**`headersHelper` configurations that keep credential variables**

Claude Code's `headersHelper` setting runs a command to create headers for a Model Context Protocol (MCP) server. Credential environment variables are not removed from that command when the server sits at user scope or local scope, in managed MCP, comes from a claude.ai connector, or is supplied by the SDK or `--mcp-config`. They also stay in place for an inline server in an agent file from `~/.claude/agents/`, from managed settings, or passed with `--agents`. Project `.mcp.json` and plugin servers, by contrast, lose them.